**Troubleshooting the Analytics page in the Claude for Government tenant admin portal (beta)**

**There is no Analytics tab.** Contact your Anthropic representative. When the tab is available, opening it loads the last 30 days.

**The dates I want aren't allowed.** Two limits apply to **First day** and **Last day**. The range can't begin before July 1, 2026, and it must fall within the last 365 days, counting today. Days are UTC days, so check the boundaries if you work in another time zone.

**I can't group by Member, combine groupings, or get daily rows.** Check the length of the range. Grouping by **Member**, combined groupings, and setting **Each row covers** to **Per day** are for ranges of up to 31 days. A longer range offers **Organization**, **Product**, or **Model** under **Group by**.

**The Download CSV menu has no "This table" file.** There are two causes. The file is for ranges of up to 31 days, so shorten a longer range. The menu also leaves it out when the loaded table has one row per organization, and in that case the **By organization** file contains the rows.

**My table is very large.** A **This table** export holds up to 50,000 rows. Fewer days, organizations, or combined groupings produce a smaller table.

**An organization administrator reports different numbers.** The Analytics page in the organization admin portal can show figures that differ from the tenant page. The matching reference is the Analytics API: over the same UTC days, an organization's requests, tokens, and any estimated spend on the tenant page equal its Analytics API totals.